**What comes back from a tunnel lookup**

Fetching an MCP tunnel by ID from the Claude API yields one object that represents that tunnel. The request is `GET /v1/tunnels/{tunnel_id}` (Get Tunnel), sent with `anthropic-beta: mcp-tunnels-2026-06-22`, and the returned object's type name is `BetaTunnel`. Because the Tunnels API is a research preview, it can change with no deprecation period.